Keep, code-exec, skill or delete: participants in Anthropic's Code with Claude 2026 Workshop W5 make that choice for each tool of an inherited inventory agent. The TODO comments in `agents/starter/agent.py` pose questions and do not dictate answers, and the workshop invites decompositions other than the one it suggests. Work proceeds in three cycles, each moving from observing to diagnosing, deciding and verifying. Together these cycles make up StockPilot's 30-minute build.